**`the certificate is not valid for the configured host`**

`the certificate is not valid for the configured host` is a mail error that a self-hosted Claude Managed Agents server writes to its log and that the `check-mail` command also reports. The configured host is the value of `mail.host`, the setting that names the mail server used for risk detection email. To fix the error, set `mail.host` to a name that is on the certificate, and restart the server.